**Mode** and **Enforce verdicts** together determine whether a failed Inference hooks request (Claude Enterprise) receives an Activity Feed entry of its own. An entry is written only when **Enforce verdicts** is on and **Mode** is **Allow the request**, for a request that proceeded without a verdict. **Block the request** and **Shadow mode** produce no individual records of failed requests. The entry gives one reason: `endpoint_timeout`, `endpoint_error` for any other problem calling your AI security server, or `internal_error` for a failure on Anthropic's side.